**MCP authorization and external authorization**

MCP authorization and external authorization are two distinct things in the Model Context Protocol (MCP), specification version 2026-07-28. MCP authorization is the required OAuth flow between the MCP client and the MCP server. External authorization, also called third-party authorization, is optional and takes place between the MCP server and a third-party resource server. It is initiated via URL mode elicitation, a request in which the server directs the user to an external URL and which may change in future protocol revisions.